Sometimes the Claude add-in for Excel, PowerPoint, Word, or Outlook can't complete Microsoft sign-in or refresh its token automatically, even though Microsoft sign-in for Foundry or a gateway is available. In an organization managed from the Enterprise Admin Console, the member then has two options. The fallback is to enter the admin's gateway token or Foundry API key in the connection form and select "Continue". The first thing to try, when it's displayed above that form, is the button labeled "Use your Microsoft account".